Browser traffic in Claude Cowork comes from the user's machine, where the Claude Desktop app runs. To the operators of the sites Claude visits, it looks like traffic from that device. This stays true even when the user steers the Cowork session from the web or from mobile.